**I'm new to sales and my team mentioned "skills" in the ZoomInfo plugin for Claude. What jobs do those handle?**

The skills in the ZoomInfo plugin are pre-built sequences that chain ZoomInfo tools into finished go-to-market (GTM) jobs. The plugin's marketplace listing names these: researching an account, mapping the buying committee, sizing the TAM (total addressable market), scoring accounts and leads, preparing for a meeting, and analyzing a competitor or tech stack. It adds that there are "many more" beyond those named. Choosing a skill by name is unnecessary, because the user describes the desired outcome and Claude picks the skill that fits best.